**Q: I assumed `/turf:destroy` just removes whatever my last deployment added. Is that how it works?**

No, its reach is wider. In the Turf plugin for Claude Code, an infrastructure-as-code tool built on OpenTofu, `/turf:destroy` tears down all infrastructure that a configuration directory manages. The scope is everything that the directory's configuration is responsible for, not only the most recent changes. Two conditions govern when it happens. The command runs only when you type `/turf:destroy`, and by default Claude asks you before a destroy, although your AGENTS.md or CLAUDE.md file can change that approval default. Check which configuration directory you're targeting before you type it.